**Q: Can we stop people from linking any GitHub org or personal account they like to our organization in Claude Code on the web?**

On Team and Enterprise plans, an Owner can limit that. Claude Code 2.1.334, released December 1, 2026, added a Git providers setting to Claude Code on the web that lets Team and Enterprise Owners limit which GitHub organizations and personal accounts can be linked to their organization. The limit covers both kinds of GitHub account, organizations and personal ones. The setting is off by default, so it restricts nothing until an Owner turns it on. If you aren't an Owner, ask one to enable Git providers for your organization.